**Q: Two files in `config/` never show up in my `ant apply` plan: `qa-environment.yaml` and `vault.yaml`. What's the smallest fix for each?**

They miss for different reasons. Anthropic's `ant apply` matches a filename only when the Managed Agents resource kind comes first: `agent.md` and `environment_staging.yaml` match, while `staging-environment.yaml` does not. Rename yours to `environment_qa.yaml`, or move it directly into `environments/`.

Renaming cannot help the vault, because a filename never makes a file a vault. Move it directly into `vaults/`, or leave it where it is and declare the type at the top level:

```yaml
# config/vault.yaml
type: vault
display_name: Team vault
```